The ai-readiness skill in the private-equity plugin of Anthropic's financial-services GitHub repository states that "Hold period drives urgency." The hold period here is the time left before the fund exits a portfolio company. According to the skill, a company 3 years from exit can afford a foundational data project. A company 12 months from exit needs something that shows up in the LTM EBITDA (last-twelve-months earnings before interest, taxes, depreciation and amortization) for the CIM (confidential information memorandum), or the project should be skipped.